A microphone or camera permission in the Zoom Video SDK for Web is reported as `'granted'`, `'denied'` or `'prompt'`. That value comes in `state`, together with a `name` of `'microphone'` or `'camera'`, whenever `device-permission-change` fires. Adding or removing a device is a separate case, and its handler is called without any payload; the event for it is `device-change`. The Zoom plugin in the anthropics/knowledge-work-plugins repository documents the pair in its events reference.

```javascript
client.on('device-permission-change', (payload) => {
  console.log(payload.name, payload.state);
});

client.on('device-change', () => {
  // no payload
});
```